**Can I look up a Claude model's context size programmatically?**

*I see `max_tokens` in the model list. That's the context window, right?*

No, that is a different number. In the response of the Claude API's beta List Models endpoint (`GET /v1/models`), the `data` array holds `BetaModelInfo` objects, and each has two token fields. The context window is `max_input_tokens`, the largest input in tokens that the model can take. The `max_tokens` field is the highest value you may set for the `max_tokens` parameter when using that model. Either field can be `null`, so check before doing arithmetic with it.

Each object also identifies itself: `type` is always `"model"`, `id` is the unique model identifier, and `display_name` is a name meant for people to read, such as in a model picker.